Token revocation follows the stop of a departing install of a Claude Enterprise MCP tunnel, and an Owner carries it out. The Owner finds the tokens by name on the tunnel's page and revokes the install's own connect token plus any setup token it received. A connect token shared with another install is the exception: keep it for now, and replace it on that other install once the last removal step is finished.